An engineer maintaining a help desk tool has written a fragile rule: if a question looks like it contains a ticket number, send it to a keyword lookup, and otherwise search by meaning. Questions that mix a number with a broader topic keep going down the wrong path.

Hybrid search removes the need to choose. As taught in the Claude Academy course "Claude with Amazon Bedrock", a hybrid strategy for a RAG (retrieval-augmented generation) pipeline runs semantic search and lexical search in parallel on the user's question and then merges their results.

Semantic search uses embeddings to find conceptually related content. Lexical search, for which BM25 is a popular algorithm, finds exact keyword matches. A question such as "What happened with INC-2023-Q4-011?" goes to both searches, and the merged results combine the two approaches for better overall relevance.